An app using Linked billing, a Claude API beta, can still be capped for a customer who entered no amount at approval. For a live app, a spend cap the customer previously saved for it keeps applying, and in its absence their default cap takes over; before going live, other cap rules hold. This is because the button the customer clicked, **Continue without a limit**, merely skips saving a new cap.